**Is the agent ID alone enough to launch my Console-built agent from code? I only copied that one value.**

You need a second value. Running a Claude Managed Agents agent (beta) from code takes two identifiers, both copied from the Claude Console: the agent ID and the environment ID. You reference the pair when you create a session. With example values in Python:

```python
session = client.beta.sessions.create(
    agent="agent_01J8XkN5uT3vHpLqRfWdY2",
    environment_id="env_01K2mPsT7hNwR4jXuLvCqD8",
    title="My first session",
)
```

Here `agent_01J8XkN5uT3vHpLqRfWdY2` is the agent ID and `env_01K2mPsT7hNwR4jXuLvCqD8` is the environment ID. Go back to Console, copy the environment ID, and replace both example values with your own. Managed Agents requires the beta header `managed-agents-2026-04-01`.